**I remember Claude Code quietly ignoring a plugin's `skills/` folder when something was off with it. Doesn't it still load the plugin with no complaint?**

That was the behavior before v2.1.265. In those versions, Claude Code treated a default component folder it couldn't check as absent, loaded the plugin without that component, and showed no error.

Since v2.1.265 the failure is reported. When the operating system returns an error other than "not found" for such a folder, `/plugin` shows a message like this:

```text
skills path couldn't be checked: /home/user/my-plugin/skills (ELOOP)
```

The component behind that path is still left out, and the plugin's other components still load. The difference is that you now see the path and the error code.